Out of habit, the developer of a knitting-pattern helper on Claude Mythos 5 builds one flat list: the persona first as a `role: "system"` entry, then the chat, with extra operator notes dropped in straight after Claude's replies.

Both placements break the Claude API's rules for mid-conversation system messages, the `role: "system"` entries that supporting models and platforms accept inside `messages[]`. Such an entry cannot be `messages[0]`, so the persona belongs in top-level `system`. The entry directly before it must be a `role: "user"` message, or an `assistant` message that ends in server-tool use. An ordinary text reply from Claude does not qualify, so the helper holds each note until the knitter's next message.

```json
"system": [{"type": "text", "text": "You help knitters adapt patterns."}],
"messages": [
  {"role": "user", "content": "How do I lengthen the sleeves?"},
  {"role": "system", "content": "Give measurements in centimetres."}
]
```